After months of watching supervisors copy numbers by hand, Priya, who looks after a factory's IT systems, wants reports to flow straight into the plant's SharePoint dashboard. Can the Claude for Manufacturing plugin simply start doing that?

A skill, one of the plugin's task routines, does not decide this alone. The plugin's command-center guidance (`shared/command-center.md` in anthropics/claude-plugins-official) says that where a write path into a plant's SharePoint or BI dashboard is genuinely wanted, it becomes a `custom-connector` conversation with an approval gate on the write, "not an assumption a skill makes on its own." This matches the plugin's README, which says nothing is applied, sent, or written to a user's systems without their say-so.

Priya's route is therefore to raise it as a `custom-connector` conversation. Until such a path exists, the plugin produces the page content and her supervisors paste it.